A design-studio operations lead hopes Claude can reach her team's shared drawing boards in Zoom, and she asks whether the Zoom plugin comes with that connection already set up.

According to the "Unreleased" changelog of the partner-built Zoom plugin for Claude in anthropics/knowledge-work-plugins, it does not. The main Zoom MCP server configuration was bundled in `.mcp.json`, the file that defines the plugin's connectors, and the Whiteboard MCP server was removed from the bundled plugin surface.

Before using the bundled MCP servers, she exports bearer tokens for the Zoom surfaces she wants Claude to use, for example:

```bash
export ZOOM_MCP_ACCESS_TOKEN="your_zoom_user_oauth_access_token"
```

The README's installation steps also list `ZOOM_WHITEBOARD_MCP_ACCESS_TOKEN`, although the changelog records the Whiteboard server's removal. Opening `.mcp.json` shows her which connectors her copy defines.